An operations manager promised to label sample cases for the agent team a month ago, but month-end work keeps taking priority. The developers ask whether a small set of tests would be enough to begin.

Anthropic's article "Don't let infrastructure slow down your agent build" says the guidance in "Demystifying evals for AI agents" still holds: 20 to 50 simple tasks drawn from real failures is a great start.

It adds a caution. As models have improved, production agents have become more complex, and so have their test cases. An expert can't write a strong test case without realistic data to base it on, and that data is often unavailable. A representative sample is hard to assemble, and the operations team has to label cases by hand. That work competes with running the business, so it gets postponed and the agent waits to be evaluated.